The **Create in AWS** step in the Claude Console is part of setting up customer-owned storage on Amazon S3 for Enterprise Frontier Safeguards (EFS), a beta feature. Customer-owned storage keeps a workspace's Sealed Safety Data in a bucket in your own cloud account. This step hands you a setup file, either a CloudFormation template or a Terraform file. Read that file before running it, since it spells out the full policy of each role, including every action and condition.